**What redirect URL do I give our identity provider when registering an OAuth app for a Claude Enterprise MCP connector? And is registering one even mandatory?**

Set the callback URL to this value:

```
https://claude.ai/api/mcp/auth_callback
```

Registration is required in one case: the authorization server (your identity provider) supports neither dynamic client registration nor Claude's OAuth client, which relies on a Client ID Metadata Document. If it lacks both, register your own OAuth client with that server, enter the callback URL above, and record the client ID.

For an MCP server behind an MCP tunnel, the connector setting **Tunnel OAuth configuration** narrows the choice. It's used with dynamic client registration or your own client, so a server without dynamic client registration needs your own client there.